The only developer at a wedding-planning app copies Anthropic's access events into a folder and trusts that the originals never change. She would like real proof, but has no appetite for writing cryptography herself.

Anthropic publishes a tool for this: `axt-verify`, its open-source verifier for the Access Transparency transparency log, at https://github.com/anthropics/axt-verify. The log is an append-only, signed record of Access Transparency events, in beta for eligible customers and read through the Compliance API. The tool needs `ANTHROPIC_COMPLIANCE_ACCESS_KEY` set. Her exported events are valid input to `axt-verify events FILE`, which proves that those copies are still committed in the log under its current checkpoint, the signed statement covering all entries. It does not re-read the Activity Feed. She needs a release that rebuilds the newest leaf version her log writes. The log is informational and is not certified to satisfy any security, privacy or regulatory requirement.